`context.callAgent<ResultType>()` is the method for AI-powered analysis available to listeners in Anthropic's Email Agent Demo. It accepts an object with three entries. `prompt` holds the instruction and email content, `schema` describes the result object using `type: "object"`, `properties` and `required`, and `model` is `"haiku"`, `"sonnet"` or `"opus"`.

```typescript
const result = await context.callAgent<ResultType>({
  prompt: "Your prompt with email content",
  schema: {
    type: "object",
    properties: { field: { type: "string" } },
    required: ["field"]
  },
  model: "haiku"
});
```